Machines in a laundromat chain are monitored by an agent whose Node client redials after outages. The developer needs an order of steps that loses no event and stops once the session is gone.

The TypeScript reference custom tool loop for Claude Managed Agents, a client that answers the agent's tool calls, connects this way, with `sessions` taken from the client's `beta.sessions`:

```typescript
stream = await sessions.events.stream(session.id);
if ((await sessions.retrieve(session.id)).status === "terminated") break;
seen.clear();
calls.clear();
states.clear();
done = false;
for await (const event of sessions.events.list(session.id)) track(event);
updateTasks();
if (done) break;
```

After that it reads the stream. Opening the stream before listing history means that no event falls between the two. `seen` holds handled event IDs, `calls` and `states` hold tool calls and their status, and `done` marks a finished turn. `track` updates them per event, and `updateTasks()` starts the needed work once after the replay.